Rotation of a **Beta token** has an immediate side effect on a Claude Enterprise MCP tunnel: the tunnel clients using that token are disconnected. For this reason, an upgrade of a tunnel on release 3.0.0 or later should not include a rotation. Check the tunnel's page for a Beta token before upgrading, and if one is listed, leave it as it is.